A game developer named Kwame has spent an evening trying to hand-write YAML so that Claude answers when teammates mention it on GitHub. He doesn't need to write it himself.

The `anthropics/claude-code-action` repository, home of the Claude Code GitHub Action, contains `examples/claude.yml`. Despite its folder name, it is a working workflow. Kwame copies it into his repository's `.github/workflows/` directory. Unchanged, it makes Claude respond whenever someone mentions `@claude` in an issue or pull request, and it authenticates with the `ANTHROPIC_API_KEY` secret, which holds a Claude API key.

Kwame's repository uses a subscription OAuth token in the `CLAUDE_CODE_OAUTH_TOKEN` secret, so he makes one edit. He replaces the workflow's `anthropic_api_key` line with this:

```yaml
claude_code_oauth_token: ${{ secrets.CLAUDE_CODE_OAUTH_TOKEN }}
```

A repository that stores `ANTHROPIC_API_KEY` can use the file as committed.